Suppose a contributor opens a GitHub pull request from a fork, or someone without write access to the repository authors one, and its checks fail. Fixing those checks and replying to review comments is work you do by hand. Either condition, a fork as the origin or an author without write access, puts the pull request among those that Claude Code's PR Steward doesn't start on.